A board game publisher has one agent that hands rules proofreading to a helper agent and runs playtest simulations as a workflow. The developer wants designers to keep chatting while simulations run, confirms that the top agent's model allows it, and considers the check done.

The check has further to go. Async tools in Claude Managed Agents (beta) let an agent work while its tool calls are open, and the `async_tools` setting covers the primary thread, the subagents and the threads of workflow runs. The requirements are:

- a configured agent whose model supports async tools
- a supported model on each predefined agent that it lists for subagents or workflows, here the proofreader and any agent listed for the playtest workflow
- an agent environment
- the latest version of the SDK or the CLI